**Claude Fable 5.2 pricing**

Claude Fable 5.2 costs $8 per million input tokens and $40 per million output tokens. Claude Fable 5.1 costs $10 per million input tokens and $50 per million output tokens, so Fable 5.2 is 20% cheaper on both rates. Anthropic gave these prices in the claude.com changelog entry that announced Fable 5.2 and Claude Mythos 5.2.